**Troubleshooting GitLab in Claude Tag threads**

**Claude does not use GitLab in a thread that started before the connector was added.** Only new threads pick up the GitLab connector on their own. In an existing thread, ask Claude to use GitLab by name.

**It is unclear whether the connector is active in a channel.** Look for GitLab on the **Claude's connectors** tab under **Organization settings > Claude Tag**. Then open a new thread in that channel and send `@Claude what can you access from this channel?`. In any channel where the connector is on, the answer lists GitLab.

**Typing `owner/repo` for a GitLab project attaches nothing.** That shorthand belongs to GitHub, where typing it in a message auto-attaches the repository. For GitLab, give Claude the full project URL, and Claude reads the project through the API.

**Cloning a private GitLab project over HTTPS fails.** This is expected even with a working connector. The connector is API-only, and its token authenticates GitLab API requests rather than git. To get a repository cloned into the session workspace, connect it through GitHub instead.

**A push to GitLab over HTTPS fails.** The cause is the same, since the token does not authenticate git. The failure applies to any project, not only private ones.